**Q: I manage our Claude Team workspace. When one of my people uses their Claude account to log in to some other app, what exactly gets handed over?**

The list is short, and it's the same on Team and Enterprise plans. With signing in to other apps with Claude (a beta feature), the app always receives an ID along with when and how that person last logged in to Claude. Two more items are conditional: the user's name and email address go to the app only if the app asks for them. The app doesn't receive the user's chats, projects, files, or memory from Claude, and it has no way to use or bill your organization's plan.